**Q: I assume account-admin in the Spotify Ads API plugin is read-only, just for looking up accounts. Is that so?**

No, it can make changes too. The `account-admin` component of the Spotify Ads API plugin, in the Claude plugin marketplace, administers Spotify Ads API businesses and ad accounts. On the lookup side, it discovers businesses and accounts, inspects profile and billing fields, and lists members. It also writes: it can update profile and billing fields, and it can create businesses or ad accounts. One limit applies to the profile and billing work, which covers only the supported fields for both inspection and updates.